**I have a script against the Compliance API. Can it back up a hidden attestation comment before we touch anything?**

It can't. Some organizations are unable to save attestation comments on the Security posture page in claude.ai because of their data-handling settings. If a comment was saved before those settings applied, it stays stored with its attestation, but the page hides it.

Nobody in your organization can read that comment through the Compliance API. The page itself won't display it, and the report that you download from the page won't reveal it either. With no way to take a copy, avoid saving again or clearing, since either can delete the comment, and contact your Anthropic account team.